**I don't want an agent running sudo on my machine just to get tests going. Does the recommended verification prompt for Claude Sonnet 5.5 allow that?**

It rules that out. The suggested system prompt paragraph, meant for skipped checks at `low` effort, limits installs like this:

```text
if all that is missing is the project's declared dependencies, install them with its own package manager and lockfile (for example, npm install or pip install -r requirements.txt), never through sudo or the system package manager, unless told not to.
```

You can therefore also tell Claude Sonnet 5.5 not to install anything. Only if no real check can run does the paragraph have the model say which check it didn't run and why, in place of reporting the change as done.